**Two places to look before trusting a client library**

*Third-party client, Claude Sonnet 4.6, need the watermark. What do I verify?*

Verify two things, then fix what you find:

1. Read the library's settings for `temperature`, `top_p`, and `top_k`, the sampling parameters that can affect Anthropic's text watermark.
2. Inspect the request body the library actually sends to the Claude API for those same three names.
3. Remove each one the library sets.

Do both checks, not just the first. A non-default value for any of the three might leave the output without the watermark. The procedure is identical for frameworks and client libraries calling Claude Opus 4.6, Claude Opus 4.5, Claude Sonnet 4.5, Claude Haiku 4.5, or Claude Opus 3.